Definely, a contract review plugin for legal teams in the Claude marketplace, lists five tools that search a vault:

```
find_precedent_in_vault
find_similar_precedent_in_vault
find_document_in_vault_by_name
find_similar_items_in_vault
find_items_by_name_in_vault
```

Two of the names refer to precedent, one to a document and two to items. Every one of them begins with `find_` and includes `in_vault`. They make up five of the plugin's 20 listed tools.